**Q: If all I have is a prospect's ID and not the ID of its call list, what can I do with it in the Zoom Auto Dialer API?**

You can retrieve the prospect. Updating or deleting it goes through a path that also contains the call list ID:

```
GET    /dialer/prospects/{prospectId}
PATCH  /dialer/call-lists/{callListId}/prospects/{prospectId}
DELETE /dialer/call-lists/{callListId}/prospects/{prospectId}
```

The GET operation, `GetProspectbyID`, sits on a shorter path whose only placeholder is `{prospectId}`. The PATCH operation, `UpdateProspect`, and the DELETE operation, `DeleteProspect`, share a path nested under the call list, with both `{callListId}` and `{prospectId}`.

All three are listed under the Prospect Management tag in the Auto Dialer reference of the Zoom plugin, a partner-built Claude plugin in the anthropics/knowledge-work-plugins repository.